**I'm new to this and my company has us on a Claude Team plan. What do I have to do before Claude can use my 1Password logins?**

Start with your plan's Owner or Primary Owner. On Team and Enterprise plans, someone in one of those roles must turn on the 1Password integration for Claude first. You also need to install and set up the required apps and extensions, and you connect 1Password in Settings > Connectors. Those two steps apply on Pro and Max plans as well. The integration, announced on July 16, 2026, is in beta in Claude Desktop on macOS, with Claude in Chrome, and it lets Claude sign in during browser tasks.